"What you changed" is an element of an AI diligence statement, the acknowledgment an author writes about AI's role in their work. It notes the places where the author applied their own expertise to revise, add to, or override content generated by Claude or another AI tool. This is the part of the statement where the author's professional judgment is most visible.